# Repeating a change in the Claude Tag API

The Claude Tag API manages Claude Tag in Slack. It is in beta and open only to Claude Enterprise organizations. None of its endpoints accepts an `Idempotency-Key`, so whether a request can be resent safely depends on the kind of change it makes.

Creating a Claude Tag Bundle is the one unsafe case. A Bundle is the resource, with an ID starting `capp_`, that holds instructions, credentials and domain entries. Sending the same create request twice produces two Bundles. When a create request times out or fails with a `5xx` status, pause briefly and list your Bundles to see whether it already exists before sending it again.

All remaining changes tolerate repetition, since the second request leaves the resource in the state that the first one produced. The response differs by operation:

| Repeated operation | Response |
| --- | --- |
| Attach a Bundle | `200`, with the Bundle target (`btgt_`) that already exists |
| Add the same credential | `409`, `credential_already_exists`, no duplicate |
| Add the same domain entry | `409`, `domain_already_exists`, no duplicate |
| `DELETE` | `404`, since the resource was already removed |

A `404` on a credential has a second possible cause. Once a person replaces that credential's secret in claude.ai, its ID answers with `404` too.

Requests that would change nothing perform no write at all, with a single exception. If the request includes a credential's secret, the credential's `updated_at` timestamp moves every time.